Claude Opus 5 with a pre-release Claude Fable 5.1 advisor was the most accurate configuration measured at the time on Anthropic's internal agentic-coding benchmark. In runs on August 24 to 25, 2026, the Claude Opus 5 executor (the model doing the task) averaged about two consultations per attempt, and an attempt cost $6.21 USD. Consultations made up $2.47 USD of that. The executor spent $1.26 USD less than Claude Opus 5 alone at its default effort, which paid for about half of the advice.